The built-in browser in Claude Cowork, part of the Claude Desktop app, lets users sign in to sites as they go. Claude remembers those logins across Cowork sessions, so signing in again isn't necessary. The consequence is that anything signed in to inside the built-in browser is available to Claude in future Cowork sessions on that computer. Users should be deliberate about which sites they sign in to, especially sites that handle money or personal information.